A backend developer at a travel company is writing code that routes each bucket verification failure from the Claude API to the right teammate. He needs something stable to switch on, and he worries about values he has never seen.

In the Claude API's External Storage beta, each failure is described by a `BetaExternalStorageFailedCheck` object, and its `check` field exists for code to branch on. The value, such as `versioning`, is only a name and carries no data of its own, so there is nothing inside it to parse. The human-readable explanation is in the separate `message` field.

His worry is justified, because new names may be added. One existing value, `other`, stands for a check that the API does not name. His switch therefore needs a case for `other` and a default branch for names added later.